An engineering manager at a logistics firm is writing next year's plan for the tools his team connects to Claude.ai. His director asks which connection method Claude.ai is favoring, so that training time goes to the right one.

These tools connect through MCP (Model Context Protocol), where the method of carrying messages is called a transport. The GitHub repository anthropics/claude-ai-mcp, the communication hub for MCP integration in Claude.ai, holds a draft announcement on deprecating SSE (Server-Sent Events). It states: "Claude.ai's MCP integration is optimizing for Streamable HTTP as the primary transport." The same draft recommends Streamable HTTP over SSE for all new MCP servers.

He can report that Streamable HTTP is the transport being optimized for as primary, and add that the statement comes from a document marked "Draft - needs comms review".